**Q: We want fallback behavior for our Claude requests, and we run on Amazon Bedrock. A teammate says the API can handle that on the server. How should we set it up?**

Your teammate is describing server-side fallback, which is configured with the `fallbacks` parameter. That feature is not available on `bedrock-mantle`, the endpoint through which Claude in Amazon Bedrock serves the Messages API. Leave `fallbacks` out of requests to that endpoint.

The replacement is the client-side fallback pattern, where the fallback is handled on the client instead of on the server. If you're bringing over code that already sets `fallbacks`, plan to move that behavior to the client-side pattern as part of the migration to Amazon Bedrock.